Claude Managed Agents treats a refusal as the end of the current turn. When a safety classifier stops the response for a possible policy violation, the turn finishes and the session becomes idle. The session's stream then has a `session.status_idle` event, and that event holds the refusal information in its `stop_reason.type` and `stop_details.type` fields. This behavior is always on, covers all models, and is in beta on the Claude API and Claude Platform on AWS.